**Self-test: async tool calls on Messages API message threads**

Background for all four questions: a message thread (beta, header `message-threads-2026-08-12`) stores a Claude conversation on the server. A create request sends everything, and a continue request sends only new messages. A *late result* is the output of an async tool call, delivered in a later request. To *replay* is to send the full conversation from your own copy in a new create request.

**1. An async call takes seven minutes and nothing else is sent meanwhile. What happens when its late result goes out on the thread?**
Expect a 404. A thread expires 5 minutes after its last request, so a call lasting minutes can outlive it. Replay the conversation.

**2. Do create and continue requests take the same async results?**
No. Any result that is valid in a request without `thread` is also valid in a create request. A continue request carrying a result may come back as a 404 with code `thread_not_found`.

**3. Apart from that 404, when else do async tools call for a replay?**
After a response that you leave out of the conversation, when the `user` message you sent last has to be changed. No later request on the thread can alter an earlier message, so make the edit in your own copy and replay into a new thread.

**4. The thread sends the `compact_20260112` edit, in the single form that compaction at a token threshold permits on a thread. A `compaction` block arrives while a call is still running. What does the next request look like?**
It has no `thread` field, yet it still carries the `compact_20260112` edit. It holds the full conversation: the messages that preceded the block, then the block itself passed back after them.